### New notifications under the custom status bar

Some Claude Code users see new notifications arrive beneath their custom status line, the bar that displays whatever their configured shell script prints. Whether this placement applies depends on one condition, namely that the user is able to run the following command in Claude Code:

```text
/notifications
```

Anyone for whom `/notifications` can be run gets new notifications positioned below the status line.